# Help desk questions about Google sign-in in Claude Desktop on 3P

These answers apply to Claude Desktop on 3P with Google Cloud's Agent Platform (formerly Vertex AI), configured for in-app Google sign-in, where the app stores a Google refresh token for each user.

**Why did my browser open when I clicked the sign-in button?**
That is the expected behavior. The **Sign in with Google Cloud** page starts a standard Google consent flow in the system browser, and the app waits for the redirect on a loopback address.

**What does the Sign in again prompt mean?**
The refresh token that the app stored has been revoked or has expired. Click the prompt, and the consent flow opens in the browser again.

**I didn't revoke anything. Why did the sign-in page return at launch?**
One explanation is that an administrator deployed a new value for `inferenceVertexOAuthClientId`. A new OAuth client ID makes the app clear the stored token and present the sign-in page the next time it starts.

**I'm signed in, so why does my local MCP server lack Google credentials?**
The sign-in isn't shared with it. The app creates no credentials file and leaves `GOOGLE_APPLICATION_CREDENTIALS` unset. MCP servers and hooks on the device, like commands in Code sessions, rely on your own `gcloud` credentials when you have them.

**Where did `.gcp-credentials.json` go?**
Versions older than Claude Desktop 5.1231.0 saved the refresh token under that name in each session's folder. Version 5.1231.0 and later delete those files at launch.